# RAINN and Its CTO: Past, Present and Next

This sequence follows William Bondurant, CTO of RAINN (the Rape, Abuse & Incest National Network), as he described his career and RAINN's work in an interview with Anthropic about its use of Claude.

**Late nineties and early 2000s.** Bondurant came up through America Online.

**Afterward.** He went to Amazon Web Services and later built out the AI network for Facebook. He had by then seen the leaps from dial-up to broadband, from on-prem to virtualization to cloud, and to AI inside AWS and Facebook.

**Arrival at RAINN.** That history, he said, meant he needed no convincing to implement AI.

**At the time of the interview.**
- The hotline had been around for 32 years, and Bondurant credited its success to the trained person on the other end of the line. He said RAINN would not replace victim services staff with AI and would use it to get people to a human being "quicker, faster, and better." He added: "The role of the technology is to clear the path between the survivor and that human being."
- RAINN's policy team worked on legislation like the Take It Down Act. According to Bondurant, this lets RAINN see tech-enabled sexual abuse (TESA) from the legislative side as well as the support side, which shapes its survivor-facing tools.
- Support specialists who needed the statute of limitations in a given state, or a local resource, had to switch to RAINN's internally maintained information database, look it up and return to the conversation.

**Next on the roadmap.** Bondurant wanted a real-time search sidebar that answers specialists' questions from that database. His stated goal was that it would surface something like the address of the nearest shelter in a given city, so the survivor doesn't wait.